The Data retention page of the Claude Console, at platform.claude.com/data-controls/retention, is where a company on Claude Platform finds out whether it has Legacy ZDR. ZDR stands for zero data retention, and Legacy ZDR is required if the company separates its customers' traffic by workspace. The setting to read is the one on a new workspace. In an organization without Legacy ZDR, workspaces have standard data retention.